Enterprise pricing serves Claude API customers whose needs go past the standard offering. Four elements can be part of it: rate limits set for the customer, discounts for volume, dedicated support, and custom terms. There are two ways to open the discussion. One is an email to sales@anthropic.com, and the other is contacting sales from within the Claude Console.